**Q: We're on NixOS. Can Claude Code Action use our own binaries?**

It can. Claude Code Action accepts custom executables through the `path_to_claude_code_executable` and `path_to_bun_executable` inputs:

```yaml
- uses: anthropics/claude-code-action@v1
  with:
    anthropic_api_key: ${{ secrets.ANTHROPIC_API_KEY }}
    path_to_claude_code_executable: "/path/to/custom/claude"
    # ... other inputs
```

The Bun input works the same way, as in `path_to_bun_executable: "/path/to/custom/bun"`. Common uses are Nix/NixOS environments, Docker containers with pre-installed executables, custom build environments with specific version requirements, and debugging issues with particular versions.

When custom paths are provided, the action skips automatic installation, so the executables must be available in your GitHub Actions environment. Versions matter too: an older Claude Code version may cause problems if the action uses newer features, and an incompatible Bun version may cause runtime errors.